In a data-science notebook assistant, the same `execute_cell` tool prints a table header in an instant or fits a model for twenty minutes. The developer's keyword rules for guessing which cells are slow keep failing, while `claude-opus-5-6` wrote the code in each cell itself.

Async tools on the Claude Messages API can leave the decision to Claude. The developer adds an input of their own to the tool, such as `run_in_background`. This is a custom input, and a tool's definition has no async setting. A call might then look like this:

```json
{ "type": "tool_use", "id": "toolu_01", "name": "execute_cell", "input": { "cell_id": "c12", "run_in_background": true } }
```

When Claude chooses it, the application answers right away with a `tool_result` whose `status` is `"running"` and sends the output later under the same `tool_use_id`. Other calls get an ordinary result. The wait tool (`wait_20261101`) must be declared in `tools`.